If an agency restricts **Allowed network hosts** and **Allowed workspace folders** in Claude for Government, shell commands that Claude runs in a Code session may still reach other hosts and touch other files. That is the case on Windows, where Claude Desktop provides no operating-system-level sandbox for Code sessions. There the limits on a command come from the user's selected permission mode and from the endpoint and network controls the agency runs itself.